A proxy address beginning with `https://` can break gateway sign-in to Claude for Government when the device runs a Claude Code version earlier than 2.1.307. The remedy is an update to Claude Code followed by a new sign-in by the user; connecting to Claude for Government (early access) calls for 2.1.336 or later in any case. The text the user sees at sign-in in this situation is `Login Error: Hostname/IP does not match certificate's altnames`.